**I assumed that because Claude for Teachers is free, training would be switched on for my account. Is that how it works?**

No, that assumption is mistaken. Anthropic's changelog entry on Claude for Teachers states it in one sentence: "Training is off for verified teacher accounts." The condition to notice is the word "verified." The statement covers the accounts of verified teachers, the same group of US K-12 educators for whom Claude for Teachers is free. A verified teacher therefore gets the free offer with training off.